Anthropic's Claude on Google Cloud page describes two of its use cases, AI agents and coding, with claims about Claude in general rather than a named model version. For agents, Anthropic says Claude is built for agentic workflows, combining strong reasoning with the conversational quality needed for seamless human-agent collaboration. For coding, it says Claude handles complex engineering tasks that would take hours or days, through top-tier performance on code, math, and reasoning.